# Questions about perceived wait and worst-case wait

*These answers describe the example agent in the Claude Cookbook's latency optimization guide (November 2, 2026), built on the Claude API in Python.*

**Did streaming make tasks finish sooner?**
No. Streaming, which sends the reply as it is generated, and showing UI while the model thinks both filled the screen earlier without changing task time. They stayed on because they shorten how long the wait feels.

**What limits the longest wait?**
The `run_task()` loop has three stops: a turn cap on model calls, a deadline computed from `TIME_LIMIT` (60 seconds in the notebook), and `max_tokens` on each request. It also adds a last-call message to the tool results one call before the cap:

```python
if len(calls) == desk_agent.TURN_CAP - 1:
    results = [f"{r}\n\n{desk_agent.TURN_CAP_MESSAGE}" for r in results]
```

`calls` lists the finished model calls, and `desk_agent` is the example agent module. The cap, the message and the timeout bounded the worst case at almost no cost for this agent.

**How is a stopped task scored?**
It is scored as wrong. That holds when the deadline raises `TimeoutError` and when `stop_reason` is `"max_tokens"` or `"refusal"`.

**Which configurations ran under these rules?**
The final test ran 32 settings on 154 tasks, three rounds each. Two loop options, prefetch and bigger pages, were switched on or off against eight model settings: Opus 5.5 with fast mode at every effort, Sonnet 5.5 at every effort, and Haiku 5.5 at medium and high.

**Why was Haiku 5.5 at low effort missing?**
Its accuracy was 90.4% against a 95% bar, a gap judged too wide for a change to the loop to close.